**Detecting tag edits on remote sessions**

*My job polls Compliance API remote sessions by `updated_at`. I figured a retagged session would turn up there. Will it?*

It may not, because an `updated_at` poll can miss a tag change. For Claude Enterprise remote sessions, watch the Activity Feed for the `ccr_session_tags_updated` activity. It has three limits:

- It gives you the IDs of the tag keys that changed. Neither the text of a key nor any value appears in it.
- No such activity is recorded when a session moves into a project or out of one.
- For a session that a chat continues in, a tag change is recorded as `claude_chat_tags_updated` instead.

To see the tags as they stand after a change, read `session.tags` from `GET /v1/compliance/apps/sessions/remote/{session_id}/messages`.